At quarter end, Priyanka, a finance business partner, flips between two tabs of one workbook, compares what was spent with what was planned, and types a short explanation beside every row. It takes most of an afternoon.

This is one of the strongest uses of Claude in Excel, which is part of the Claude add-in for Microsoft 365 and works on the workbook she has open. A single prompt covers the whole job:

```
Pull the actuals from the Q3 sheet, compare them to the Q3 plan in the same workbook, and write the variance commentary in column F next to each line item.
```

The request names where the data lives, what to compare it with, and where the output belongs. The commentary lands in the sheet itself, beside each line item, so Priyanka has nothing to paste in from a chat window.